Rafael runs cloud infrastructure for a company whose developers reach Claude through Amazon Bedrock. His colleagues want to pick a model from a menu without reading long resource identifiers, while he sometimes needs the exact identifier to check which entry is which.

Claude Code 2.1.334 improved the model menu for this case in the VS Code extension's "new look" interface. On Bedrock, an application inference profile is identified by an ARN. In that menu, these ARNs now show as either a model family or a short ID.

The complete value stays reachable, because the full ARN sits in the tooltip. A developer scans the short labels to choose a model, and Rafael brings up an entry's tooltip when he wants the whole ARN. The improvement applies to the new look on Bedrock.